Kenji uses two applications on his Windows PC, both of which sandbox their commands with the same library install. One needs to talk to a local development server, and the other is configured to keep local servers out of reach. He hopes each can keep its own preference.

They cannot. In Anthropic Sandbox Runtime (srt) on Windows (alpha), the `network.allowLocalBinding` key is written per session, but the loopback mode it names belongs to the machine. Every session, from every application that uses the install, must ask for the mode that was installed. Two applications needing different values therefore cannot share a machine.

Kenji has to settle on one value for both applications and install to match, with or without `--allow-loopback`. A session asking for the other mode fails with `wfp_loopback_mismatch` and does not start.